One setting on an existing notification destination has to change, and the integration consultant handling it worries that he will wipe the other settings unless he resends all of them.

In the Claude API's beta organization Webhooks API, that worry does not apply. The Update Organization Webhook Endpoint operation changes only the fields that the request contains: "Only the fields you send are changed." Any field he leaves out keeps its current value, so he does not need to copy the full configuration into the request.

The update uses the POST method on the path of the individual organization webhook endpoint:

```
POST /v1/organizations/webhooks/{webhook_endpoint_id}
```

He replaces `{webhook_endpoint_id}` with the endpoint's ID and sends just the field he wants to alter. The ID matters here, because a POST to `/v1/organizations/webhooks` without it is the create operation.